**Keyword Research for Etsy: An Overview of the Plugin**

Keyword Research for Etsy is a plugin offered in the Claude marketplace for people who sell on Etsy and want to study keywords, tags and niches. Its listing describes four things that it does. It finds phrases for a seller's product, it compares estimated searches with competing listings on one map, it shows what top listings use, and it saves the good phrases to the seller's own keyword list.

**Parts of the plugin**

The plugin has two kinds of component. The first is a connector called Makebox, which connects to mcp.makebox.ai. The second is a set of five skills, each described with a task and the seller requests that call for it:

- compare-keywords
- find-keywords
- keep-keyword-list
- learn-from-top-listings
- niche-report

**Where saved phrases go**

Saving phrases, the last of the four functions, is the job of keep-keyword-list. This skill works on the seller's own Etsy keyword list, which is held in MakeBox, and it can save to that list, show it or clean it up. Phrases do not have to come from the plugin's own research, since the skill also accepts phrases pasted from an eRank export. The marketplace description of keep-keyword-list gives several requests that call for it: a seller wants to save keywords, wants to import an eRank CSV, or wants to see the keywords already saved.